**A `grep` that matches too much**

Suppose an agent in Claude Managed Agents runs the built-in `grep` tool and gets 150,000 characters back. Since that exceeds 100,000 characters (roughly 25,000 tokens, though characters are what is counted), the platform saves the result to a sandbox file without any setting being enabled. An equally long response from an MCP (Model Context Protocol) tool would be handled the same way. The behavior is known as offloading large tool outputs.